If a log shows a 400 response whose message begins as follows, the request tried to turn thinking off on Claude Sonnet 5.6:

```text
"thinking.type.between_tools" is not supported for this model.
```

That model offers no way to disable thinking, because all of its requests use adaptive thinking. The cause is a leftover setting from Claude Sonnet 5.5 code, where it served as the off switch for thinking: `thinking: {"type": "between_tools"}`.